"Can I rehearse the whole customer sign-up before launch without touching real accounts?" asks the developer of a veterinary clinic's note-taking tool, whose clinics will pay for Claude usage themselves.

On Claude Platform, that arrangement is Linked billing, a beta feature of the Claude API in which customers pay through their own Claude organization. The product is registered as an OAuth app in the Claude Console, and every new app begins in testing. The developer therefore has two routes: rehearse linking with the production app and its test users, or register a second app purely for testing.

A second app shares none of four things with the first. Connections, test users, status, and the operator service account (the non-human account that bills linked customers) all belong to a single app. A test app consequently needs a service account that isn't already another app's operator.